An e-reader app defines a word when the reader taps it. To speed up the pop-up, the developer added this line to the system prompt for Claude Fable 5.2, which runs at `medium` effort:

```text
Answer directly. Do not deliberate.
```

The delay didn't go away, and that is expected. In Anthropic's testing, an instruction to answer directly without deliberating didn't stop Claude Fable 5.2 from thinking at `medium` effort and above, so wording of this kind isn't a dependable off switch.

The control for how much the model thinks is the `effort` level, which also affects turn time and token use. When basic requests are slow or costly, lower it for those turns. Word lookups are well-specified and high in volume, which is what `low` suits. Set `effort` to `low` and compare definition quality on the app's own test words.